A volunteer coding a neighborhood tool-lending site is about to show the Claude name and logo on the login screen, and she wants to read the rules before she does. For the Claude sign-in button, which is part of Claude Platform OAuth, those rules are in the Linked Identity Terms at https://www.anthropic.com/legal/linked-identity-terms. They set out how a developer may use the name and logo on a button with a phrase such as "Continue with Claude" or "Link your Claude identity".

The Linked billing button looks the same but refers to a different document, the Linked Billing Beta Terms, so a site that offers only sign-in reads the Linked Identity Terms for this question. Claude Platform OAuth itself is a Beta Service that can change during the beta and might not be suitable for production use.